Claude Sonnet 4.5 is a retired model with one stated exception. Its ID, `claude-sonnet-4-5-20250929`, stopped being available on Nov 30, 2026 on the Claude API, Claude Platform on AWS, Claude Models on Google Cloud (Anthropic managed) and Microsoft Foundry. Amazon Bedrock sets its own schedule, and its `bedrock-runtime` still serves Claude Sonnet 4.5.